Users of a photo editor say things like "make it warmer and crop tighter," and Claude responds by requesting edits through tools. The preview pane shows one change at a time, so when a response holds three edit requests, the developer's code keeps the first and throws the others away.

Several calls in a single response is the Claude API's default behavior. To cap it, set `disable_parallel_tool_use`, a boolean that lives inside the `tool_choice` object:

```json
"tool_choice": {"type": "auto", "disable_parallel_tool_use": true}
```

Claude then uses at most one tool per response, and the discarding code can go. Any `tool_choice` value can include the flag. With `auto`, "at most one" includes zero, so the editor still handles a text-only reply. The `auto` form works on models such as Claude Opus 5.5 and Claude Sonnet 5.6, which reject the `any` and `tool` types with a 400.